# Planning memo: what to confirm before a Ruby job adopts a Claude 5.5 model on Amazon Bedrock

Our nightly Ruby job writes release summaries through Claude in Amazon Bedrock, the Messages API on the `bedrock-mantle` endpoint. The proposal is to run it on Claude Opus 5.5, and the target code looks like this:

```ruby
require "anthropic"

client = Anthropic::BedrockMantleClient.new(aws_region: "us-east-1")

message = client.messages.create(
  model: "anthropic.claude-opus-5-5",
  max_tokens: 1024,
  messages: [{role: "user", content: "Summarize today's merged changes."}]
)

text_block = message.content.grep(Anthropic::Models::TextBlock).first
puts text_block.text if text_block
```

The `grep` call keeps only text blocks from the reply's content, `first` takes the earliest, and the trailing `if` skips printing when there is none.

**Access comes first.** Amazon Bedrock sets access criteria model by model, and Claude Opus 5.5 is not among the models marked Open (open to all Amazon Bedrock customers). Neither are Claude Sonnet 5.5 (`anthropic.claude-sonnet-5-5`), Claude Haiku 5.5 (`anthropic.claude-haiku-5-5`) or Claude Opus 5 (`anthropic.claude-opus-5`), so falling back to one of them raises the same question. All four are served on `bedrock-mantle`, and someone needs to read their criteria on the Amazon Bedrock model access page in the AWS console.

**Tooling comes second.** Whoever makes the change with Claude Code should be on its latest version, which is the one to use with Claude in Amazon Bedrock. Running `claude update` upgrades it.

**The edit itself can be delegated.** Claude Code migrates a project's code to a newer model when given this prompt:

```text
/claude-api migrate this project to the latest Claude Opus model
```